**Q: Our official brand guide lists our voice traits word for word. Surely that alone gets Voice Attributes a High score?**

Not by itself. When Tribe AI's Brand Voice plugin for Claude Cowork scores the Voice Attributes section of generated brand guidelines, High requires two things together: the attributes appear in the official brand guide, and they are also demonstrated in templates or calls. Attributes found in only one document type are rated Medium, and so are attributes inferred from multiple conversations. Low applies when they are inferred from a single source or from indirect evidence. If the traits live only in the brand guide, the section rates Medium until templates or calls show them in use.